Data handling for Claude Managed Agents (beta) is described under two programs, zero data retention (ZDR) and HIPAA, and the status under each is "Not eligible". Webhooks are included in both results. The programs differ in one respect. ZDR has an exception, for self-hosted Managed Agents under Legacy ZDR. The HIPAA status has no such exception and applies to every Managed Agents sub-feature.